Some requests from a HIPAA-enabled Claude API organization fail with a `400` error when they use an uncovered feature, and others complete normally. Neither result changes the feature's status. A developer deciding where protected health information (PHI) may go should therefore look at whether the feature is marked HIPAA eligible and keep PHI away from those that are not, because such features remain outside HIPAA readiness even when the request goes through.